**Side by side: stopping an MCP tunnel install with four deployment tools**

The way you shut down one install of a Claude Enterprise MCP tunnel depends on what deployed it. In all cases, use the departing install's own cluster context, name, and directory.

| Tool | Before | Stop | After |
| --- | --- | --- | --- |
| Helm | Nothing extra | Scale down, wait, `helm uninstall` | Nothing extra |
| Argo CD | Turn off automated sync | Scale down and wait only | Delete the install's Application |
| `kubectl apply`, including Kustomize | Nothing extra | Scale down and wait only | Delete the resources in the install's manifests |
| Docker Compose | Go to the deployment directory | Stop the client, remove the containers | Remove any daily renewal from the host's schedule |

The three Kubernetes tools start from the same commands:

```bash
kubectl -n mcp-tunnel scale deployment/mcp-tunnel --replicas=0
kubectl -n mcp-tunnel wait --for=delete pod --timeout=330s \
  -l app.kubernetes.io/instance=mcp-tunnel,app.kubernetes.io/component=gateway &&
  helm uninstall mcp-tunnel -n mcp-tunnel
```

With Argo CD or `kubectl apply`, drop the `helm uninstall` line and the `&&` ahead of it, and do the final deletion only when the pods are gone. Should the 330-second wait expire, run `kubectl -n mcp-tunnel get pods` and look for a stuck pod before you try again.

Docker Compose takes one line:

```bash
docker compose stop tunnel-client && docker compose down
```

Then run `docker compose ls -a`. For each other project that it shows from the same directory, repeat the line with `-p <name>` after both occurrences of `docker compose`.

Two conventions apply to the whole removal procedure. Helm commands assume `values.yaml` and the name `mcp-tunnel`, and an install that has a different name uses it wherever `mcp-tunnel` appears. Argo CD and `kubectl apply` users follow the Helm instructions at any point where their tool has none of its own.